Standard, deadline within 2 weeks, and urgent are the three ratings that mark how pressing a law clinic case is as it passes between student cohorts. They fill the last column of a Transitions table whose other columns are case, outgoing student, incoming student and practice area. Above that table sit these counts:

```markdown
**Departing students:** [N]
**Incoming students:** [N]
**Active cases transitioning:** [N]
**Cases closing at semester end (no transition):** [N]
```

This layout opens the cohort summary that the `/semester-handoff` skill produces in the legal-clinic plugin of Anthropic's claude-for-legal repository.